The pre-setup checklist for using Keycloak with workload authorization grants from self-hosted Claude Managed Agents has four items:

* Keycloak is at an `https` URL, and that URL doesn't redirect.
* The clocks on Keycloak and on the deployment's servers differ by less than 30 seconds.
* The deployment's issuer URL and key set file are on hand.
* The MCP server's exact URL and its scope names are known.

The administrator confirms all four before creating the realm.